Daniel builds tooling for a design agency's client reviews on Zoom, and he wants to mark the moments when someone begins or finishes showing their screen. The Zoom plugin's RTMS webhooks reference, in Anthropic's knowledge-work-plugins repository, covers this under screen share events, which come via msg_type 5.

The events are delivered on subscription. After subscribing, Daniel's client receives `SHARING_START` when a participant starts screen sharing and `SHARING_STOP` when a participant stops. These two names are separate from webhook events such as `meeting.rtms_started` and `meeting.rtms_stopped`, which report that the RTMS stream as a whole is ready or has ended. To mark each presentation in a review, he handles `SHARING_START` as its beginning and `SHARING_STOP` as its end.